An engineer maintaining a chat widget handles the incremental pieces of Claude's output with a switch statement. He wants to know how many cases it needs so that no kind of piece falls through unhandled.

In the beta Messages API of the Claude API, a change to a content block is typed as `BetaRawContentBlockDelta`, and it is a union of six delta types:

- `BetaTextDelta`
- `BetaInputJSONDelta`
- `BetaCitationsDelta`
- `BetaThinkingDelta`
- `BetaSignatureDelta`
- `BetaCompactionContentBlockDelta`

His switch currently covers text and JSON input only, which is two of the six. To be exhaustive against the beta reference, he adds cases for citations, thinking, signature and compaction deltas. A widget that shows only prose can still include those four branches and choose to ignore them.